**Isn't the `claude_code` preset what makes the Claude Agent SDK read CLAUDE.md? And where does it look for the file?**

The preset has nothing to do with it. Loading of CLAUDE.md, the file of persistent project context and instructions, is controlled by setting sources, and the SDK reads a file when the matching source is enabled:

- `'project'` loads `CLAUDE.md` or `.claude/CLAUDE.md` from the working directory.
- `'user'` loads `~/.claude/CLAUDE.md`.

Both are enabled by default `query()` options. To name one explicitly in Python:

```python
options=ClaudeAgentOptions(
    setting_sources=["project"],
)
```

The TypeScript option is `settingSources`. The `claude_code` preset only selects the Claude Code CLI's system prompt, which is a separate choice.